Port 9000 on host `0.0.0.0` is where the Python sample server listens in the quickstart for MCP tunnels, a Claude Platform research preview. It offers a single tool that returns a greeting for a name, with `"world"` as the default:

```python
from mcp.server import MCPServer

mcp = MCPServer("hello-server")


@mcp.tool()
def hello(name: str = "world") -> str:
    """Say hello to someone."""
    return f"Hello, {name}!"


if __name__ == "__main__":
    mcp.run(transport="streamable-http", host="0.0.0.0", port=9000, stateless_http=True)
```

The host, the port, the `streamable-http` transport and `stateless_http=True` are all arguments to one call, `mcp.run`.